When onboarding and offboarding people, controlling workspace access or auditing API keys becomes too much clicking in the Claude Console, a developer can script that work instead. Claude Platform offers the Admin API for this purpose. Through it, code manages the members, invites, workspaces and API keys that belong to an organization. It serves two organization types: Claude Console and Claude Enterprise.